**Counting the levels in a trace of a Claude call from PHP**

*I assumed the span from the Anthropic PHP SDK and the span from the Claude API would sit side by side under my handler's span. A colleague says that's wrong. What does the tree look like?*

Your colleague is right: the two are not siblings. A span is one timed operation in an OpenTelemetry trace, and when you call the Anthropic PHP SDK from inside one of your application's own spans, three of them nest:

1. Your application's span is the outermost.
2. The SDK span sits inside your span.
3. The Claude API span sits inside the SDK span.

This shape depends on where the call is made. Your span has to be the active one (`$span->activate()`) while the SDK call runs.